A session's ID is all that a Java program passes when it wants that Claude Managed Agents (beta) session removed. Picture a batch job that saved the ID when it opened the session, downloaded the output files, and now has no further use for it. The job hands the ID to the sessions service under the beta namespace of the Anthropic Java SDK, and the method to call is `delete`.

```java
var sessionId = session.id();
client.beta().sessions().delete(sessionId);
```